**Q: Silly question, maybe. My little Python script for async tools in Claude Managed Agents printed the agent's replies, then `Session idle: end_turn`, and quit. Did something time out?**

That line is the normal ending, and it means the turn is over. Your script prints it itself, when the event stream delivers a `session.status_idle` event whose stop reason has the type `end_turn`:

```python
case "session.status_idle":
    if event.stop_reason.type != "requires_action":
        print(f"Session idle: {event.stop_reason.type}")
        break
```

The `break` leaves the stream loop, which is why the program exits right afterward. An idle event alone isn't enough to call the turn finished: at `requires_action`, a tool call still waits on your client, so the loop keeps reading. Managed Agents is in beta, under the `managed-agents-2026-04-01` header.